Priya maintains her firm's client records and is asked whether connecting Claude would only let it look things up or also let it add entries. Her firm uses Redtail, Orion's CRM, and is considering the Orion plugin for Claude.

The plugin lists ten Redtail tools, and their names show both kinds of action. Three are named for adding or creating:

- `redtail_add_activity`
- `redtail_add_opportunity`
- `redtail_create_note`

Two are named for getting a record:

- `redtail_get_activity`
- `redtail_get_contact`

Three are searches:

- `redtail_search_activities`
- `redtail_search_contacts`
- `redtail_search_opportunities`

The last two list reference data:

- `redtail_list_activity_reference_data`
- `redtail_list_opportunity_reference_data`

Priya can report that the Orion plugin includes tools for adding activities, adding opportunities and creating notes alongside seven retrieval tools. Orion states that the plugin respects existing Orion and Redtail permissions.